**Watching a Claude Code session without costing it tokens**

Claude can watch another of your sessions on this machine while triggering no turn there and using none of its tokens. If the watched session is idle already, meaning its turn ended with nothing queued, the notice comes back immediately. The order differs when Claude also has something to say: the message reaches the other session first, and the notice follows afterward. With both sessions on Claude Code v2.1.236 or later, the first case is `notify_when_idle` sent standalone through `SendMessage`, and the second is the same input attached to a message.